Which model should take over the job of tagging recipes by cuisine? A developer at a meal-planning startup faces this question after restoring an archived pipeline whose tagging step names `claude-instant-1.1`. No current model in his head has "Instant" in its name, and he does not want to guess.

Anthropic publishes a recommended replacement for each model that it deprecates. For the Claude Instant family, the answer is `claude-haiku-4-5-20251001`, and it holds for all three IDs: `claude-instant-1.0`, `claude-instant-1.1` and `claude-instant-1.2`.

Leaving the old ID in place is no option on the Claude API. The Claude Instant models were retired on November 6, 2024, which means that requests to them fail. He replaces `claude-instant-1.1` with `claude-haiku-4-5-20251001` in the tagging step and checks the resulting tags against a set of recipes that he has already labeled.